The `/validate-data` skill in Anthropic's Data Analyst plugin attaches a reason to several of its red flags, the result patterns that it says warrant investigation. Counts or sums that are exact round numbers suggest a filter or default value issue. Rates exactly at 0% or 100% may indicate incomplete data. Identical values across time periods or segments suggest that the query is ignoring a dimension. Results that perfectly confirm the hypothesis warrant investigation because "reality is usually messier".